`paid-media-analyst` is included in Windsor.ai for Paid Media, a Claude marketplace plugin made by Windsor.ai. It is a paid media analyst scoped to one business or one client in Windsor.ai. Its intended use is multi-step performance work across that business's ad platforms, among them Google Ads, Meta Ads, TikTok Ads, LinkedIn Ads, Microsoft Ads and Amazon Ads.